**Q: How long does the commercial-legal plugin's first-run interview take, and what is it trying to find out?**

About ten minutes, according to the opening script in the cold-start-interview skill (anthropics/claude-for-legal). In that script Claude introduces itself as your commercial contracts assistant and says it wants to learn how your team actually works before reviewing anything: "not generic best practices, but *your* playbook, *your* escalation rules, *your* deal breakers." It starts with a few questions. After those, it asks you to point it at a handful of recently approved agreements, so it can see the positions your team takes in practice and not just in theory.